**Management features that Claude for Intune supports**

Claude for Intune, the managed version of Claude for iOS for Enterprise plan organizations that use Microsoft Intune, supports two Microsoft controls. The first is Intune app-protection policies, which IT teams can apply to the app on iPhones and iPads whether the company or the employee owns the device. The second is Microsoft Entra Conditional Access.